A small agency runs an agent that drafts podcast show notes using Claude Managed Agents and Claude Sonnet 5.6. Costs came in about ten percent above the estimate, though the code that starts sessions says nothing about location. A teammate recalls fixing the agent to US processing when it was first defined.

That explains the difference. In Claude Managed Agents, `inference_geo` on an agent's model configuration pins the geography that serves model requests. When it is pinned to `"us"`, model requests in sessions running that agent are priced at 1.1x the standard rate, the same multiplier that US-only inference carries on the Messages API for Claude 4.6 and later models. The pin can be overridden per session at session creation. An agent with no pin follows the workspace's default inference geo on each request.